`WWW-Authenticate` is the HTTP header in which a Model Context Protocol (MCP) server can supply the URL of its Protected Resource Metadata, under `resource_metadata`, when it returns `401 Unauthorized`. That metadata lists the server's authorization servers. The 2026-07-28 MCP specification sets two related obligations for clients: they MUST be able to parse `WWW-Authenticate` headers, and they MUST be able to respond appropriately to `HTTP 401 Unauthorized` responses from the MCP server.